At a manufacturing firm that runs ADFS, Ingrid connects the Claude apps gateway to single sign-on and finds that the tokens contain no field called `email`. The user's address appears under `upn` instead, and some test accounts from another setup carry both.

The gateway looks for the address in the `email` claim of the id_token, the identity token issued at sign-in, unless told otherwise. The `email_claim` field in the `oidc` block of `gateway.yaml` changes where it looks, and ADFS emitting `upn` is a known reason to set it. The field accepts three forms: a flat key, a JSON Pointer for a nested claim, or a list of fallback keys in which the first key present is used.

Ingrid chooses the list, so `email` wins when it exists and `upn` is used otherwise:

```yaml
oidc:
  email_claim: [email, upn]
```